Suppose the pilot run of a new eval for a Claude app used only a handful of the inputs. Its score cannot be the eval's reference number, so the claude-api skill's build-eval workflow runs the complete set on the model of interest. Had the pilot included every input, reusing its results would be enough. In either case, the full-set result is called the baseline, and it is the number quoted when the eval is handed over.